The Claude sign-in button belongs on the login page of any connector that supports sign-up with Claude, a beta service whose behavior can change. Place it beside the other login options. People who created their account through Claude have no password with your product, so the button is how they get back in on later visits. Adding it doesn't replace the rest of the page: some people never see the **Continue with Claude** dialog box that Claude shows when a connector is added, and the login page has to keep working for them. Developers should also plan for people who lose access to Claude.